**Which subjects do Claude smart reports treat as off-limits?**

Smart reports, available on Claude Enterprise plans for analyzing how a team uses Claude, call these subjects restricted topics. There are seven categories:

- Protected characteristics
- Health and medical
- Union activity
- Harassment, whistleblower, or legal
- Political or religious views
- Personal life
- Sentiment about people

Two rules apply to every category on the list. You can't ask custom questions about it, whether you adapt a template question or write your own. And when Claude identifies a session as involving one of these topics, that session is used only for aggregate analysis and gets no session summary in the report. Neither rule can be turned off.